`always_ask` pauses a tool call for confirmation in Claude Managed Agents (beta), as does `auto` when it makes no determination. Such calls carry an `evaluated_permission` of `ask`, and the basic loop that follows dynamic workflow runs skips them, so each one waits indefinitely. Add a branch that answers every `agent.tool_use`, `agent.mcp_tool_use` or `agent.custom_tool_use` event with that value. Have it deny when nobody is attending, and never let it allow every call, since that turns `always_ask` into always allow.